**The scanner blocked a skill that I, as admin, believe is fine. Can I make an exception for it?**

You can in Claude Desktop 20.24353.0 or later, provided the page of the skill or plugin has the **Copy fingerprint for your admin** button. To allow something that skill scanning blocked in Claude Desktop on third-party (3P):

1. Read the files of the skill or plugin first.
2. Have the user click **Copy fingerprint for your admin**.
3. Add the fingerprint to `skillScanningAllowedFingerprints`.

If an earlier version of the app blocked the skill or plugin, the user must upload it again before you follow these steps.